**Reviewing an emailed slide deck alongside the discussion**

An investment banking associate gets a pitch deck by email, with a long thread of comments about it. His workaround is to paste the comments into a note and flip between windows.

The Claude for Outlook add-in reads `.docx` and `.xlsx` attachments inline, but a `.pptx` attachment takes a different route. He opens the deck in PowerPoint with the email thread loaded as context, using the capability called Work across M365 apps. Through it, Claude for Outlook shares context with Claude for Excel, PowerPoint, and Word, so Claude can work across his open Office apps in a single conversation without him copying between them. The setup instructions go by the same name, "Work across M365 apps".

Claude for Outlook is generally available on Pro, Max, Team, and Enterprise plans and is not available on Free.